**Which Claude models improved at multi-image extraction and screenshots**

Pulling data out of several images in one context, processing images, and reading screenshots or UI elements during computer use all depend on a model's vision. Anthropic identifies two models whose performance on these tasks rose relative to earlier Claude models: Claude Opus 4.5 and Claude Opus 4.6. Their gains are especially notable with more than one image, and they extend to more dependable screen interpretation in computer use.